**Check for new commits**, on a plugin's page in the developer portal for Anthropic's directory (claude.ai/directory/manage), is how a developer gets a fix scanned right away. It applies when a plugin version didn't pass the directory's checks but the submission wasn't rejected. Push the fix to the tracked branch, which is the GitHub branch the directory watches for new versions, and then select the control. Skipping that step delays the result until the directory's next scheduled check finds the commit. A rejected submission takes a different route, through **Resubmit for review**.